**No manual cleanup after a person is placed**

After a routing rule places someone in an organization in Claude for Government, the tenant administrator does not need to delete the entries that marked that person as unplaced. Those entries are removed automatically. This applies to records of refused attempts under **Rejected sign-ins** and to unlinked directory entries under **Synced, not routed**, both found on the Identity and access page.